**I assumed my workspace key could manage its own workspace through the Admin API. Am I wrong?**

That assumption is mistaken. The Claude Platform Admin API endpoints for managing workspaces don't work with any key scoped to a single workspace, and that includes workspace keys. Use one of these credentials instead:

- a Console Admin API key
- an access token with the `org:admin` scope
- a personal key or service account key scoped to the organization

For the third option, the key carries the permissions of the user or service account it belongs to, so check what that identity is allowed to do. These credentials are for the Claude API directly. On Claude Platform on AWS and Claude Models on Google Cloud (Anthropic managed), use the platform's base URL and credentials.